An engineering firm maintains a structural calculation helper on Claude Opus 4.5 (`claude-opus-4-5-20251101`). It already caps reasoning with `budget_tokens`, the thinking token budget, and now wants leaner responses overall without giving up reasoning on hard load problems. The effort parameter fits, and this model is a special case: among models that offer only extended thinking, Claude Opus 4.5 alone supports effort. On it, the two controls operate side by side, and one doesn't replace the other. The order is to choose the effort level that suits the task first, using `output_config.effort` on the Messages API request, and then size `budget_tokens` to the depth of reasoning the task requires. Claude Opus 4.5 is deprecated on Anthropic-operated platforms, which the firm should factor into how long this setup lasts.